# Briefing for a Budget Owner: What Adopting Message Batches Changes

**The proposal.** Engineering wants to route bulk Claude work through the Message Batches API. Today each Messages request is sent separately and answered immediately. With batch processing, many requests are submitted together and run asynchronously.

**The benefit.** Costs fall by 50 percent and throughput rises. The trade is that answers are not immediate, so only work that can wait should move.

**Work that fits.** Good candidates include large-scale evaluations with thousands of test cases, moderation of large volumes of user-generated content, insights or summaries over big datasets, and bulk text generation like article summaries and product descriptions.

**Availability.** The feature is stable on three platforms: the Claude API, Claude Platform on AWS, and Claude Models on Google Cloud (Anthropic managed). Every active Claude model supports it.

**Spending control.** Batches are scoped to a Workspace in the Claude Console, where a spend limit can be configured. Treat that limit as approximate for batch work: high throughput and concurrent processing mean a batch might exceed it slightly.

**Visibility.** All batches created in a Workspace, results included, can be viewed by requests running in that Workspace.

**Data handling.** The API has to store data for asynchronous processing and retains it for 29 days, which makes it ineligible for zero data retention (ZDR).

**Protecting what was paid for.** Results are downloadable for 29 days from the batch's creation. After that the batch remains visible, but its output cannot be downloaded, so the team should save results within that period.